A deleted, nonexistent or parent organization, one under another parent, one that a single-organization key does not cover, and a non-UUID `organization_id` all look alike to a client of the Compliance API's Security posture endpoint. So do an organization outside Claude Enterprise or without Security posture (a Claude Console organization, for instance), a turned-off page, an unserved organization, a nonexistent path, and a failed availability check, which a later request can get past. The identical reply warrants no immediate retry and does not show that no controls failed. It is 404 `not_found_error`.